`sessions.create` is the only call that can attach a memory store to a Claude Managed Agents session. A memory store (public beta) holds small text documents that persist across sessions, and it counts as a session resource. It is passed in `resources[]`, the array that also carries `file` and `github_repository` resources. `sessions.resources.add()` does not accept `memory_store`, so there is no way to attach one afterwards. Because attaching is a session call, it uses the `managed-agents-2026-04-01` beta header.